A computer science student named Wen wants to build a coding agent for a capstone project. Searching the npm registry turns up many packages with "claude" or "agent" in their names, and Wen can't tell which one is Anthropic's own toolkit for TypeScript.

The right one is the TypeScript Claude Agent SDK, which lets developers programmatically build AI agents with Claude Code's capabilities. It is published on npm under the `@anthropic-ai` scope, and its full package name is `@anthropic-ai/claude-agent-sdk`. One command installs it:

```sh
npm install @anthropic-ai/claude-agent-sdk
```

Wen should type the name exactly, with the scope included, and check that the machine runs Node.js 18 or later, since the package lists Node.js 18+.